A freelance developer porting Python to TypeScript keeps an unreachable branch to stay faithful to the original, and the compiler then treats the value inside it as impossible. The toml 0.10.2 run in Anthropic's code-migration-kit-with-claude-code repository, which migrated that Python library to TypeScript, met this problem at encoder.py:260. The "skeptic round 1" audit of the run's inventory rows found that the variable `t` must be declared with this type:

```ts
Array<string|number|(string|number)[]>
```

The reason is narrowing. Under strict `tsc`, the TypeScript compiler in strict mode, the dead branch otherwise narrows to `never`, the type that holds no values. Declaring `t` as an array whose elements may be a string, a number, or an array of strings and numbers avoids that outcome at this site. The row itself was among the 20 that the audit confirmed.